`sdktrace.NewTracerProvider(sdktrace.WithSyncer(exporter))` builds an OpenTelemetry tracer provider around an exporter, the component that outputs spans. Paired with a `stdouttrace` exporter, it prints each span from the Anthropic Go SDK to the console. The provider is then registered, a shutdown is deferred, and a propagator is set before the client is created:

```go
exporter, err := stdouttrace.New(stdouttrace.WithPrettyPrint())
if err != nil {
    panic(err)
}
provider := sdktrace.NewTracerProvider(sdktrace.WithSyncer(exporter))
defer provider.Shutdown(ctx)
otel.SetTracerProvider(provider)
otel.SetTextMapPropagator(propagation.TraceContext{})

client := anthropic.NewClient()
```

The propagator line lets Claude API spans join the trace, because OpenTelemetry for Go registers no propagator by default.